**`policyHelper` shadowed by cached server-managed settings**

A `policyHelper` defined in MDM or in `managed-settings.json` can be shadowed when Claude Code launches with cached server-managed settings. Version 2.1.257 (September 1, 2026) changed what happened next: as soon as the fetch reported those server-managed settings removed, Claude Code acted at once, and the helper ran (or exited) without waiting for the next launch. The release also began showing policy helper refresh failures in `/status`.